After a declined turn in a server-stored conversation, the saved response id is discarded and nothing from that turn joins your local history. With no id to continue from, hand-written code starts a new thread on the following turn, where the refused messages are dropped or reworded. One obligation survives: any outstanding `tool_use` must still be answered with a `tool_result`. This handling applies to message threads, a Messages API beta, whenever a reply's `stop_reason` is `"refusal"`.